`inferenceGatewayAutoModeServerChecks` is a temporary setting that Claude Desktop v4.16336.0 (2026-11-03) added for third-party (3P) deployments. It stays off unless it is turned on. When enabled, it has the provider behind the organization's gateway check risky Auto mode actions. To make that possible, it sends the provider session details such as folder paths and a user name.